A developer unsure how hard Claude Code should work on a new task needs a starting point where most work gets completed and resources are not wasted. Each model has a mid-range setting tuned to that balance, so that the majority of tasks finish without overspending. This per-model setting is the default effort level, and it is where a developer should start.